**Debugging and auditing MCP tasks from the sending side**

For debugging and for audits, the party that sends a task-augmented request in the Model Context Protocol is advised to keep its own records. Two kinds are named, both as SHOULD recommendations: a log of task lifecycle events, and a record of each task ID alongside the operation it belongs to. That sending party is called the requestor in SEP-1686 (Tasks), a proposal dated 2025-10-20. SEP-1686 now stands as history of the experimental tasks feature in the `2025-11-25` specification; the draft specification moves tasks into the `io.modelcontextprotocol/tasks` extension.